**Turning off project sharing as a Claude organization owner**

*If I switch off project sharing, does everyone get kicked out of projects already shared with them? And can I restrict only certain roles?*

People and groups who were already added to a classic project keep their access. While sharing is off, users just can't share projects with new users or groups.

On Team and Enterprise plans, owners can disable sharing for the whole organization. Doing it for specific roles is available on Enterprise plans.

One side effect matters: turning off **Share projects** also turns off **Public projects**. Disabling Public projects for the organization makes existing public projects private, so anyone whose only access came from a project being public loses it.